The morning after his company's admin switched providers centrally, Tomás, a backend developer, found that his terminal coding assistant wouldn't start. A colleague in finance reported that her Microsoft 365 add-in couldn't connect either.

The admin had saved Claude Models on Google Cloud (Anthropic managed) as the inference provider in the Enterprise Admin Console, which also managed those two products. That connection serves Claude Desktop on 3P. Claude Code outside Claude Desktop doesn't use it: Claude Code takes the provider and credentials that the computer sets, and it doesn't start when the computer sets no provider. Tomás's machine therefore needs a provider and credentials set on the computer itself. The Claude for Microsoft 365 add-in can't connect through this connection at all.

An admin should check whether the console manages either product before saving this provider.